**An agent keeps its old effort level through several tool calls**

Picture an agent built on the Claude API that adds a `system` message setting effort to `low` right after an `assistant` turn, then sends back tool output. Claude's next reply still uses the earlier level. The returned turn held nothing but `tool_result` blocks, which are not new input, and `low` begins only once a `user` turn with new input arrives. This is the rule of per-message effort (beta, select models) for any position other than directly after a `user` turn with new input.